The `termination-review` skill in the employment-legal plugin of Anthropic's claude-for-legal repository closes its attorney brief with questions a non-lawyer can put to counsel before a termination. In the skill's words they are: "is this a clean term; do we need more documentation first; does the release need specific language; do we need to stagger decisional units". Here "term" is short for termination, and decisional units are relevant to the release rules for group terminations.